**Game Overlay and `Cmd+Esc` on macOS**

Game Overlay is a macOS system feature that uses `Cmd+Esc` by default on macOS Tahoe and later. Because the system takes the key press, VS Code doesn't receive it, and `Cmd+Esc` does nothing in the Claude Code VS Code extension. To give the shortcut back to VS Code, open **System Settings > Keyboard > Keyboard Shortcuts > Game Controllers** and uncheck **Game Overlay**.